Lena maintains a typed client library for a research assistant app. She has found two nearly identical definitions for the citations on/off setting and has to decide whether one class can model both.

The two differ in one detail. In the Claude beta Messages API, `BetaCitationConfig` (singular "Citation") has a boolean field `enabled` with a default of false. `BetaCitationsConfigParam` (plural "Citations", ending in "Param") also has a boolean `enabled`, but there the field is optional and no default is listed for it.

A value with the field set fits either shape:

```json
{ "enabled": true }
```

To match both definitions, Lena declares `enabled` as a boolean defaulting to false on `BetaCitationConfig`, and as a boolean that may be absent on `BetaCitationsConfigParam`. `enabled` is the only field on each object.